**What's the pattern for a true wall-clock cutoff on each request in a homemade Managed Agents poll loop (Python, async httpx)?**

Enforce it outside the HTTP library, because `httpx` and `requests` timeouts are per-chunk and reset on every byte. Track `time.monotonic()` at the loop level, and cancel a request that exceeds your time budget. With async httpx, wrap the call in `asyncio.wait_for()`. A watchdog thread is the other option.

```python
import asyncio, time

# http: async httpx client; url: .../v1/sessions/{id}/events
async def poll(http, url, headers):
    deadline = time.monotonic() + 600
    while time.monotonic() < deadline:
        try:
            resp = await asyncio.wait_for(http.get(url, headers=headers), 30)
        except asyncio.TimeoutError:
            break
        print(resp.json())
        await asyncio.sleep(5)
```

The numbers are example budgets. For Claude Managed Agents, the SDK's `client.beta.sessions.events.list()` remains the preferred route.